**Cluster requirements for self-hosted Claude Managed Agents? GKE only?**

You need Kubernetes 1.30 or later, plus three capabilities:

| Requirement | On Google Kubernetes Engine (GKE) |
|---|---|
| The Agent Sandbox controller | The Agent Sandbox add-on |
| Nodes that run gVisor | A GKE Sandbox node pool |
| A network plugin that enforces NetworkPolicy | Dataplane V2 or Calico |

GKE is not the only option. On another kind of cluster, the install steps for self-hosted Claude Managed Agents are the same, but the cluster prerequisites and a few Helm chart values differ. The software itself ships as a release archive with two Helm charts, and you request access to it through your Anthropic account team.